**Q: Which HTTP statuses should I expect from the Claude Tag API's domain error codes? I'm filling in a lookup table.**

Two statuses cover them: `400` as the rule, and `409` for a single exception.

| Code | Status |
| --- | --- |
| `domain_already_exists` | `409` |
| `domain_read_only` | `400` |
| `domain_limit_exceeded` | `400` |
| `credential_host_restricted` on a domain entry | `400` |

Domain errors come from requests that change a Bundle's domain entries, the rules that allow or block hosts. The error messages call those entries "Bundle Domains", which is worth noting in your table for anyone who searches logs. General failures, such as `401` for a missing or unrecognized key, are separate from these. The API is in beta for Claude Enterprise organizations only.